Anthropic's Zero Trust for AI agents guide gives a practical starting procedure for AI alert triage. A team picks one noisy detection rule with a known-high false positive rate and wires a frontier model into that rule's alert stream, with read-only access to the underlying data. The model produces a structured disposition for every firing. For two weeks, the team measures how often the model agrees with a human reviewer. If the agreement rate is tolerable, it expands to the next rule. The guide warns, "Do not try to automate the whole queue at once."